Delete Session (Amazon Bedrock), the Claude API beta endpoint that permanently deletes a Managed Agents session, responds to a successful request with HTTP 200 and a JSON body such as:

```json
{
  "id": "sesn_011CZkZAtmR3yMPDzynEDxu7",
  "session_id": "sesn_011CZkZAtmR3yMPDzynEDxu7",
  "type": "session_deleted"
}
```

In this example, `id` and `session_id` hold the same value, which starts with `sesn_`. The `id` field is deprecated, so `session_id` is the one to read.